The practice-area intake templates of Claude for Law School Clinics, a plugin in Anthropic's claude-for-legal repository, are the per-area question files behind the `/client-intake` skill. They are populated at cold-start from the intake form, or forms, of the supervising professor. When the professor provides no form, `/client-intake` turns to the default question sets, which are written in Step 2 of `client-intake/SKILL.md`.